A chat app that pipes visitors' questions straight into an agent session gives those visitors the operator's voice. On Claude Managed Agents (beta), when the server evaluates tool calls under the `auto` policy, relayed end-user text counts as your instruction, like everything else in `user.message` events and like a `user.define_outcome` event's description. The safeguard is `always_ask`, the policy that makes a call wait for your approval. Such an app should apply it to `bash`, and to each custom tool (one your application runs) that a visitor's words should not be able to trigger by themselves.